Engineers in an incident channel hold context that an on-call agent lacks, so the oncall-kit is designed to let them challenge a diagnosis by replying in the thread as they would to a colleague, for example: "could this be the schema change from noon instead?" The Claude agent must test such a challenge against the data and return with evidence whichever way it points, without defending its original conclusion. That requirement is part of the agent's standing rules, as Anthropic's `ONBOARD.md` describes them.